Approval of the plan is a hard gate in eval hill-climbing, the loop that improves a Claude-powered app by running a fixed eval, reading the failures, changing the codebase and rerunning. No file is touched until the user gives a clear yes. The plan covers three things: a scope table, who applies each change, and a short approach paragraph. It is offered by default, without the user having to request it, because an agreed plan lets the user trust the loop enough to stop checking in every twenty minutes.